**Why can't I keep going on the same thread after `stop_reason: "refusal"`? Feels wasteful to start over.**

The refused turn might already be stored, and a continue request has no way to remove it. On Claude API message threads (beta, header `message-threads-2026-08-12`), continue requests only add messages to the conversation that the server holds. Start a new thread with a create request (`"thread": {"type": "create"}`) that leaves out or rephrases the turn that led to the refusal.

One case is different, so inspect the response first. If it contains a `compaction` block, the thing refused was the compaction summary. The API stored nothing in that case, and this recovery doesn't apply.